**Giving a cron job an interpreter that has the SDK**

Installing the Claude Agent SDK for Python with `%pip install` in a notebook does nothing for a cron job, since that install lands only in the notebook's environment. Cron uses the interpreter named in the command, so that interpreter must have the package. It must also be Python 3.11 or newer, or the Claude Cookbook's repository reviewer script, `scheduled_review.py`, stops at its first import. The recipe's answer is a dedicated virtual environment, `.venv`, inside the directory the script runs from:

```
python3 -m venv .venv
.venv/bin/pip install "claude-agent-sdk>=0.2.140"
```